**Using a `regex` grader on long output**

A `regex` grader in `claude plugin eval`, Claude Code's plugin testing command, matches a pattern and involves no judge model. Applied to a file's contents, it checks the whole file the same way every time. That makes it the recommended choice for long output such as a generated file. An `llm` grader, which asks a model for a verdict, is less suitable there because its answers vary more as the text gets longer.